**My understanding is that Garner Health sees letting everyone build their own Claude Code workflows without telemetry as risky. Did they really say that?**

They did. Speaking to Anthropic for its August 7, 2026 article on running Claude Code's auto mode in production, Garner Health's platform engineering manager Evan Magnussen said: "If we were to say, everyone go build your own workflows, and we have no telemetry, that would be very dangerous." He credited two things for Garner's confidence: "Because we have the telemetry, because we've built out workflows that are relatively standard, we have much more confidence." Auto mode is the Claude Code setting where a classifier evaluates each agent action and blocks those that look potentially harmful.